**Q: I opened one of our groups in Claude Enterprise and saw people from a sister organization. Did we accidentally let them into our org?**

No. Claude Enterprise manages groups at the parent organization level, and each group propagates to every child organization under that parent. When several organizations share a parent, a group's member list can therefore include people who belong to one of the other organizations.

Appearing in that list doesn't give them access to yours. Custom roles, the sets of capabilities you define and assign to groups, grant those capabilities only to group members who are part of your specific organization. Someone from the sister organization gets nothing in your organization from a custom role you attach to the shared group.